An IT help desk bot escalates stubborn tickets to a different model in the middle of a chat. Its developer wants to know whether Claude Opus 5.6, on taking over, can use what the first model already reasoned about the broken printer.

That depends on which model started the conversation. With the full history sent through the Messages API, reasoning carries over to Claude Opus 5.6 from Claude Opus 5.5, Claude Sonnet 5.6, Claude Haiku 5.5, and earlier models in those classes. Among Claude Fable and Claude Mythos models, it carries over only from Claude Fable 5.2 and Claude Mythos 5.2.

A ticket that begins on Claude Haiku 5.5 therefore reaches Claude Opus 5.6 with its reasoning intact. For a Fable or Mythos model other than those two, the API drops the thinking blocks (the parts of the history that hold reasoning) and doesn't bill for them.